**Rollback in a memory store is a manual procedure**

Rollback of a memory in a Claude Managed Agents memory store (beta) has no dedicated restore endpoint and is assembled from ordinary calls. First retrieve the memory version you want, meaning the immutable `memver_...` snapshot of an earlier state. Then write that version's `content` back. A memory that still exists takes the content through the update endpoint, `POST /v1/memory_stores/{memory_store_id}/memories/{memory_id}`. A deleted memory is recreated through the create endpoint, `POST /v1/memory_stores/{memory_store_id}/memories`, which works only while the wanted version is still retained.